**Preventing the official marketplace from registering itself**

Imaging new laptops for a coding bootcamp, Marek sees that the official plugin marketplace shows up by itself once someone opens Claude Code in a terminal. To stop that, he delivers this environment variable through the `env` block of managed settings:

```
CLAUDE_CODE_DISABLE_OFFICIAL_MARKETPLACE_AUTOINSTALL=1
```

Interactive terminal sessions then skip auto-registering the official marketplace. A marketplace already registered stays in place.

The variable leaves a lasting mark: a machine that started once with it set doesn't resume auto-registration after it is unset. Marek may not need it at all, because the managed `strictKnownMarketplaces` allowlist and `blockedMarketplaces` blocklist gate the same auto-registration without the variable.